**Ended scripts when you didn't interrupt**

Ended scripts in a Claude Managed Agents (beta) session with async tools don't always trace back to your interrupt. Other cases include these:

- The agent ends the script.
- The server can't resume it.
- The thread's open scripts pass their memory limit.
- A rule at the budget cap ends it.
- An error of the kind that ends scripts occurs.
- A stop other than the budget fails the thread of a workflow run.

In each case the server also closes the script's open calls, even calls that wait on you.